**Claude Code self-hosted runners behind an egress proxy that wants fresh credentials**

Some egress proxies, which handle outbound traffic, demand a newly issued `Proxy-Authorization` header each time a connection is made. Support for that kind of proxy came to the Claude Code self-hosted runner in version 2.1.238, dated August 20, 2026. The release gave the `claude self-hosted-runner` command a pair of options for this case, named `--proxy-authorization-file` and `--proxy-authorization-command`.